**Claude Cookbook: "Reproduce Claude's agentic search benchmark scores in the Messages API"**

This Python notebook, published on June 25, 2026, builds a harness on the public Messages API that reproduces Claude's published scores on two agentic search benchmarks, DeepSearchQA and BrowseComp. The harness has three main ingredients. Programmatic tool calling lets Claude run search and fetch from sandboxed code. Server-side compaction, a beta, summarizes long histories. Task budgets, also a beta, set a total token allowance for the task. The loop can be adapted to BrowseComp or to a custom deep-research benchmark by replacing the dataset, editing a few configuration lines, and swapping the grader.